# One run, two runs: reading the sample size behind Claude's SWE-bench Pro scores

A benchmark score says little until its number of runs is known. Anthropic's internal measurements on its subset of SWE-bench Pro, a benchmark of long-horizon software engineering tasks, mix single runs with two-run figures. A setting here means an effort level, the per-request control that trades cost for intelligence.

| Model | Setting | Runs | Dates (2026) |
| --- | --- | --- | --- |
| Claude Opus 5 | default | 2, averaged | August 4 |
| Claude Opus 5 | `low` | 1 | August 4 |
| Claude Sonnet 5 alone | default | 2 | ten days after its August 8 advisor runs |
| Claude Fable 5.1 | default | 1 | August 26 |
| Claude Opus 5.5 | `low`, `medium`, `high` | 2 each | September 19 to 20 |
| Claude Opus 5.5 | `xhigh` | 1 | September 19 to 20 |

Some results therefore stand on a single run. Claude Fable 5.1's 92.3% at $1.19 USD per solved task, counted over 478 problems, is one. Another is the finding that Claude Opus 5.5 at `xhigh` scored about 1.4 points above `high` at 2.5 times the cost. By contrast, the 77.4% for Claude Sonnet 5 alone, which is the baseline for its pairings with a Claude Opus 5 advisor, has two runs behind it.

Claude Fable 5.2 ran once at `low` and once at `high`, its default on the Messages API. In the `high` run, a safety monitor in the evaluation environment halted one attempt before it finished. Its changes had passed the tests, yet it is scored as a failure; omitting it would put `high` at 96.5%.

Claude Opus 5 and Claude Opus 5.5 shared one control: a cap of 16,384 tokens per turn.